"Idle means finished" was the assumption behind a property manager's maintenance-report builder, whose PHP loop stopped listening at the first sign of the agent resting. Reports came back cut short every time the agent wanted approval for a step.

A Claude Managed Agents session emits `session.status_idle` with a stop reason, and one reason, `requires_action`, means the session is waiting on your code. In the PHP SDK (`$client->beta` namespace), test that reason before leaving the loop:

```php
foreach ($stream as $event) {
    // handle the event; answer paused calls here
    if ($event->type === 'session.status_idle' && $event->stopReason->type !== 'requires_action') {
        break;
    }
}
$stream->close();
```

`$stream` is the session event stream from `streamStream()`. When the reason is `requires_action`, stay in the loop and respond to each paused call at the event that announced it. For any other stop reason, break out and then close the stream.